`decision` and `source` on the `claude_code.tool.blocked_on_user` span record how a permission wait ended in Claude Code's OpenTelemetry traces (beta). `decision` is `accept`, `reject` or `cancelled`; `cancelled` means Claude Code stopped waiting for a permission decision and didn't run the tool. For `accept` or `reject`, `source` says where the decision came from, such as `config`, `hook` or `user_temporary`. For `cancelled`, it says what ended the wait. The pair `cancelled` and `user_abort` means a message needing immediate delivery interrupted the turn while the permission prompt or auto mode check was pending.